**"How the Claude Code team does code review"**

"How the Claude Code team does code review" is an Anthropic article in which the Claude Code team shares its own review process. The process runs from Claude verifying its own work to risk-tiered human approval, meaning human sign-off organized into tiers by risk. It addresses the problem of reviewing code at the volume that agents produce it. The article also provides a checklist for adopting the process.